**"Is the deploy check done yet?" arrives mid-pause**

The user types that question while the application, using async tools on the Claude Messages API, is leaving Claude's pause request unanswered. The hold ends now. One `user` message carries the answer to the pause and any late results, with the question at the very end. When a call remains running, Anthropic's recommendation is to append a space plus the following to the `content` of the `wait` answer:

```text
If a message from the user follows that you have not answered and it needs a tool call, make that call now. Otherwise write your reply in a response with no call, even if you can only say that the work is still running. Do not call wait in that response.
```